**Rate limit fields in the Anthropic PHP SDK: `group`, `include_inherited`, `source`**

`group`, which carries a `display_name`, was added to rate limits in version 0.50.0 of the Anthropic PHP SDK on 2026-09-18, and that release deprecated `group_type`. Two more names, `include_inherited` and `source`, were added in version 0.52.0 on 2026-09-28. Those two apply to workspace rate limits specifically.